A workflow diagram is the last step of the agent-building exercise in Claude Academy's AI Fluency for Scientists (beta). Once Claude has built the agent, an AI that works toward a goal on its own, the diagram helps you understand the workflow it will follow. Ask in the same chat: "Now make a diagram to help me understand the workflow that the agent will follow, broken down into granular steps, with an input and an output at every step."